# Self-check exercises: Claude Messages API stop reasons

Every successful Claude Messages API response has a `stop_reason` field stating why generation ended. The exercises assume requests to `claude-opus-5-6`.

**1. A request sets `stop_sequences=["END", "STOP"]`. How does the caller learn which one ended the output?**
It confirms that `stop_reason` is `"stop_sequence"`, then reads the response's separate `stop_sequence` field, which identifies the sequence that fired.

**2. A response containing a tool call arrives with `stop_reason: "schema_enforcement_failed"`. May the tool run?**
No. This rare value signals output that doesn't match the schema. The whole response is discarded, and none of its tool calls are executed.

**3. What does an empty `end_turn` response look like, and will resending it help?**
It is exactly 2–3 tokens long and has no content. The typical reason is that Claude considers the assistant turn complete, particularly after tool results. Returning the finished response with nothing added leaves that judgment unchanged, so an unmodified retry doesn't help.

**4. What is wrong with this user message?**

```python
{
    "role": "user",
    "content": [
        {"type": "tool_result", "tool_use_id": "toolu_123", "content": "6912"},
        {"type": "text", "text": "Here's the result"},
    ],
}
```

The text block follows the `tool_result` directly. A history built this way shows user text after each tool result, and Claude ends its turn to fit the pattern. Send the `tool_result` block alone.

**5. The structure is fixed and responses are still empty. What is left?**
As a last resort, when `response.stop_reason == "end_turn" and not response.content`, a Python client runs `messages.append({"role": "user", "content": "Please continue"})` and calls `client.messages.create` again. The exception is an async tool call that is still running, where this prompt must not be used.